One question decides between the two recommended replacements for the deprecated Claude Opus 4.5: can the organization meet the data retention requirement attached to Claude Opus 5.6? If it can, the migration target is `claude-opus-5-6`, which is Anthropic's default recommendation. If it can't, the fallback is `claude-opus-5-5`, the API model ID of Claude Opus 5.5.